An online furniture retailer wants Claude to read two supplier sites, limited to their catalog pages. A domain entry in the Claude Tag API (beta, Claude Enterprise organizations only) can express this in one allow rule, because each field that you send in `match` is a list.

There are four: `hosts`, `ports`, `methods` and `path_patterns`. Both allow and block entries require `hosts`. Ports run from 1 to 65,535.

```json
{
  "match": {
    "hosts": ["oak.example.com", "pine.example.com"],
    "ports": [443],
    "methods": ["GET"],
    "path_patterns": ["^/catalog/"]
  },
  "action": {"type": "allow"}
}
```

A request matches only when it fits at least one item in every list. A `GET` to `/catalog/chairs` on either host over port 443 matches this entry. A `POST` to the same path doesn't, since it fits nothing in `methods`.